**Partial rollouts for higher-stakes Managed Agents agents**

When a prompt mistake would be costly, switching every caller to a new version at once is more exposure than necessary. The approach for higher-stakes agents is to pin only a fraction of sessions to the new version, compare how it performs against the existing one, and promote it fully afterwards. Used like this, Managed Agents agent versioning does the job of a feature flag for prompts.